**I set the Microsoft 365 tools that make changes to Needs approval, so Claude always has to ask me, right?**

Not in **Auto**. In that **Permission mode**, Claude can use a **Needs approval** tool of the Microsoft 365 connector without asking, unless an automated check flags the action as risky. The check can miss risky actions, and new conversations can start in **Auto**. Selecting **Skip all approvals** in Cowork removes that check too.

To approve each change, look for **Permission mode** in the message box. If the setting is there, select **Manual**, which can also read **Manually approve**. In Claude for iOS and Claude for Android, select **+** to find it. Do this before you ask for a change.